**Q: We have storage tied to different user profiles, and some tied to none. How do I narrow the Terraform listing down, and can I pick out the unbound ones?**

Set `user_profile_ids` on the Anthropic Terraform provider's `anthropic_beta_external_storages` data source. It returns only External Storage bound to one of the user profile IDs you list, which have the form `uprof_...`. The list can hold at most 10 entries, and repeats count toward that limit.

An empty entry and an empty list behave differently. An empty entry matches storage bound to no user profile, so this finds your unbound storage:

```hcl
data "anthropic_beta_external_storages" "unbound" {
  user_profile_ids = [""]
}
```

An empty list, `user_profile_ids = []`, matches nothing at all.